A Google Cloud project that belongs to another organization can grant access to the identity that Claude uses through Claude Tag's federated agent access, and Claude can then reach resources in that project. Admins should restrict the connection's allowed hosts to the services that Claude's work requires. To narrow which projects the identity reaches, for the permissions on Google's list, the control to bind is a Principal Access Boundary policy.